**A collector event with no matching message in the SSH session**

An organization's OpenTelemetry collector can receive an event for a check whose message the user hasn't seen in the Claude Desktop SSH session. From version 3.6556.1, Claude Desktop holds one of two messages back while the other is showing, and adds it only once the first stops applying. Entering `/status` reveals the sandbox's state in the **Sandbox** row in the meantime. The pair consists of the policy message and the `overridden` sandbox message ("isn't fully applied").